**Credentials and locking for `claudeCodeProcessWrapperEnabled`**

`claudeCodeProcessWrapperEnabled` makes Claude Desktop on 3P (third-party deployments) start Claude Code through a corporate launcher, and that launcher has two jobs. It should supply a credential, such as `ANTHROPIC_AUTH_TOKEN`, and it should keep `ANTHROPIC_BASE_URL` or set the gateway's URL. Otherwise replies can fail. To keep users from changing the key, set it in the MDM profile and on any bootstrap server named there. A profile that holds more than app-behavior keys also needs `disableDeploymentModeChooser`.